# Troubleshooting: 400 errors after changing the advisor tool

These entries cover the Messages API's advisor tool (beta), through which an executor model consults an advisor model mid-response.

**A 400 appears after you edited or removed the tool, and the history holds thinking blocks.** Taking the advisor out counts as an edit to `tools`, and so does altering its `model`, `max_uses`, `max_tokens`, or `caching`. Any such edit invalidates the thinking blocks from earlier turns. Where the executor model runs the prefix check, the API can reject the request. Set `thinking.block_binding.prefix_mismatch_behavior` to `"drop_block"`, which tells the API to discard those thinking blocks. Keep the setting on the affected request and on all subsequent ones in the conversation. It is a beta setting that requires the `thinking-binding-controls-2026-08-01` header.

**A 400 `invalid_request_error` appears when resuming after `pause_turn` without the tool.** The paused response held a `server_tool_use` block for an advisor call that had not yet run. With the advisor missing from `tools`, that block has no definition to execute against. Put the advisor tool back, and include it in any request made while a call is pending.

**A 400 appears on a continuation that uses Resumable Messages.** When a request enables Resumable Messages (beta), a `pause_turn` response is continued by means of its resumption token. A continuation that turns the feature on but supplies no token can be refused with a 400. Send the token from the paused response.

To tell these apart, check the history for an advisor `server_tool_use` block lacking a result, compare `tools` with the previous request, and see whether Resumable Messages is enabled.